**Questions and answers: who can open an artifact, according to the Claude Compliance API**

These answers refer to activity types returned by `GET /v1/compliance/activities`.

*Does `claude_artifact_published` mean the artifact became public?*
That depends on where the artifact was created. For one created in a chat, publishing a new version is the action that made it publicly viewable. For one created outside a chat, the type is written on save, even for private artifacts, and for some artifacts on edits to stored content that yield no new version. Those edits, and automatic saves during continued editing, may be logged periodically for the person and not once per save.

*Where do access changes appear, then?*
Changes to who can access an artifact are recorded separately, as `claude_artifact_sharing_updated`. Views are recorded as `claude_artifact_viewed`.

*An admin locked the artifact as unlisted. Did anyone lose access?*
No. `claude_artifact_listing_lock_updated` records an organization admin setting or removing a lock that stops the owner from listing the artifact again. The lock has no effect on who can open it.

*How do I know an outsider gained access?*
Look for `claude_artifact_invite_accepted`. It shows that someone outside the organization signed in with a verified account and accepted, and can now open the artifact; `invitee_user_id` names that person.

*Who invited them, and was it changed later?*
The actor on `claude_artifact_invite_created` is the member who invited or re-invited the address. `claude_artifact_invite_role_updated` shows a member altering the access level of a pending or accepted invitation, and `claude_artifact_invite_revoked` shows a member withdrawing it along with any access it granted.